A product manager for a writing app asks her engineer which identifiers come attached to a record of messages that Anthropic flagged. The engineer opens the JSON and needs to know where to look.

The record is a compliance review case, read from the Claude API with the beta Get Review Case endpoint, `GET /v1/compliance/review/cases/{case_id}`, using an Admin API key with the `read:compliance_review_cases` scope. The field to open is `transcripts`. It is an array, and each entry holds an `item_id` and a `user_profile_id`:

```json
"transcripts": [
  {
    "item_id": "item_id",
    "user_profile_id": "user_profile_id"
  }
]
```

Since `transcripts` is an array, the engineer loops over it and collects both values from every entry. Despite the field's name, no conversation text comes back, because a review case lists the flagged messages by ID and doesn't include their content.